**Case walkthrough: moving findings to the people who can use them**

This invented scenario shows how information travels out of two Claude Enterprise features, smart reports and in-app surveys. The people are fictional, while the capabilities are those Anthropic described in October 2026.

Dana leads an engineering group and is not an admin. An owner of the organization has let her run smart reports for her own group, an option that exists so that those closest to the work can act on the findings.

Her report divides the group's work into workstreams, which are clusters of work that Claude identifies. For each workstream she can see the spend. The report also lists the deliverables produced and the most common points of friction. In her case these are a missing connector and a failed tool call, the two examples Anthropic gives.

Next she opens the recommendations, which every report gathers into a single consolidated list. One item is a recurring workflow that could be turned into a skill. Another is a rule to add to the code repository. Dana cannot handle all of this alone, so she shares the connector finding as an artifact with a colleague who can act on it. Any finding in the report can be shared this way.

Meanwhile an admin, Luis, is running an in-app survey to get the members' own perspective on their work with Claude. He watches responses appear on the survey page as they come in, and when he wants to work with them elsewhere he exports them to a spreadsheet.